**How to arrange Claude Code in your VS Code window**

These steps set where the Claude Code VS Code extension appears and how it looks. Version numbers refer to the extension.

1. **Choose the interface.** Claude starts in the chat panel unless you set `claudeCode.useTerminal` to `true`, which launches it in terminal mode instead. The default is `false`.

2. **Choose the location.** `claudeCode.preferredLocation` takes `sidebar` or `panel`. The default, `panel`, means an editor tab.

3. **Decide on locking.** With `claudeCode.lockEditorGroups` at its default of `true` (v2.1.274 or later), the extension locks the editor groups Claude starts for its tabs. A file you open while a Claude tab has focus then lands in a different group. Turning the setting off stops new locks, but groups already locked stay that way until you unlock them.

4. **Decide where sessions open.** Set `claudeCode.openSessionsInActiveGroup` to `true` (v2.1.335 or later, default `false`) and tabs opened from the sessions list use the active group whenever no editor group holds Claude tabs.

5. **Pick a design.** `claudeCode.newLook` (v2.1.333 or later) switches the design of both the chat panel and the sessions list. Its default varies by install. The change needs a window reload, so run **Developer: Reload Window** from the Command Palette in each open window.

6. **Know what a reload does to work in progress.** If Claude was in the middle of a step, `claudeCode.continueAfterReload` (v2.1.274 or later, default `true`) has it pick that interrupted step back up in the restored session.